A developer building a gym's booking assistant on Claude with Amazon Bedrock has reached the point where her server fetches the class timetable that Claude asked for. Her draft code prints the raw rows straight to the member, who had asked which yoga class still has space tonight.

One step of tool use is missing. Tool use lets Claude access outside information through a four-step exchange, and the last step is the final response. Her server sends the fetched timetable back to Claude, which in code means handling the ToolResult part. Claude then uses that external data to provide a complete, informed answer to the original question. The member gets a reply about tonight's yoga classes that Claude has written from the current timetable.